**I'm new to writing proposals and honestly have no idea what headings mine should have. Does the doc-coauthoring workflow fall apart if I can't give Claude an outline?**

It covers that case. The doc-coauthoring skill in Anthropic's anthropics/skills GitHub repository is a set of instructions that Claude follows to co-write documents with a user. If you don't know what sections you need, it tells Claude to suggest 3-5 sections appropriate for the document type, based on that type and on the template. Claude is then told to ask whether the structure works for you or whether you want to adjust it. Only once the structure is agreed does Claude create the initial document, with placeholder text for every section, and begin filling it in.